**Decision guide: does a Linux project built on the Zoom Video SDK call for raw video capture?**

The Zoom plugin for Claude sits in the partner-built section of Anthropic's `knowledge-work-plugins` GitHub repository. Its Video SDK skill for Linux includes an example titled "Raw Video Capture (Linux)", which names the situations in which a developer should use raw video capture. The deciding question is whether the application needs video frames, meaning the individual images that make up a video, for one of three purposes.

1. **Will the application record or transcode the video?** Transcoding means converting video from one encoding to another. The example lists "recording/transcoding" as a single case for raw video capture.
2. **Will the application run computer vision on the video?** Computer vision is software analysis of what images contain. This is the second case that the example lists.
3. **Will the application stream the video to a third party?** Sending the video on to an outside destination is the third listed case.

A yes to any of these questions matches the example's advice to use raw video capture.

One further question concerns scope: is a small base to build on what the project needs? The example says, "Use this pattern when you need a minimal starting point for frame capture and downstream processing." Downstream processing is whatever work happens to the frames after they are captured. A developer should therefore read the pattern as a place to begin the capture work.

The example's path in the repository is `partner-built/zoom-plugin/skills/video-sdk/linux/examples/raw-video-capture.md`.